Lucia, a marine biologist, analyzes sensor readings in VS Code. She runs the Claude Code CLI in the integrated terminal and asks Claude to try a calculation in her notebook, but nothing runs there. So far she has been pasting suggested snippets into cells herself.

The tool for this job is `mcp__ide__executeCode`, part of the `ide` MCP server through which the CLI connects to the Claude Code VS Code extension. It runs Python code in the active Jupyter notebook's kernel, and it has three requirements: an active notebook, a Python kernel, and the Jupyter extension, whose identifier is `ms-toolsai.jupyter`.

Lucia checks them in turn. The Jupyter extension is installed and the notebook is active, but its kernel is not a Python one. She switches to a Python kernel and asks again. She still confirms each run before the code executes.